**Auto-reload in the Claude Console**

Auto-reload is a feature on the Claude Console's Billing page (platform.claude.com/spending/billing) that Claude API organizations with standard rate limits can turn on and configure. It lets the organization set a threshold at which the account automatically charges the card on file to replenish usage credits. Its limits deserve careful thought. They keep service continuous, and they also serve as a safeguard against unexpectedly high usage that could come from a leaked API key or from mistakes in code.